**Q: If t09 and t12 pass in the support-desk eval, that proves the diagnostics agent followed its prompt rules, right?**

It doesn't. The as-tool plan in `anthropics/single-agent-loop-kit`, audited on 2026-10-09, found that nothing in the eval graded the rules at `diagnostics.md:3-5` directly. That file is the prompt for the `diagnostics` subagent, which reads device logs, and the rules in question are that WARN log lines are informational, that the answer is five sentences, and that no log lines are pasted in. Tasks t09 and t12 passed as long as the error code E42 and the fix appeared in the reply. The plan's break map recorded "none" for these three rules, which marks a gap to raise.